**New to agents here. The built-in shell, file and web tools in Claude Managed Agents are fine, but how does my agent reach tools that some other provider offers?**

Use an MCP server. In Claude Managed Agents (beta), MCP servers are the route for connecting Claude to external tool providers, and they are one of the four supported tool categories next to Bash, file operations, and web search and fetch. They belong to the agent, which is the definition that bundles the model, system prompt, tools, MCP servers and skills. You create that agent once and then reference it by ID whenever you start a session, so you define the MCP servers with the agent instead of rebuilding the setup for every task.